**Doesn't `"default"` cover every kind of refusal in server-side fallback?**

*I set `fallbacks` to `"default"` on the Claude API, figuring that handles everything. Some refusals still come straight through to my app.*

It doesn't cover all of them. Server-side fallback (beta header `server-side-fallback-2026-07-01`) retries refused requests on another model, but each refusal has a category, and certain categories are excluded: the API never retries those.

A second explanation is specific to `"default"`. The refusal's category might have no recommended model that you have access to. If the model you requested has permitted fallback models, try listing them by name in `fallbacks` in place of `"default"`. Retrieving the model with the beta shows its permitted list in `allowed_fallback_models`.